**I thought streaming in the Anthropic Ruby SDK only gave you events, with no access to the HTTP response. How am I supposed to see rate limit information?**

Streaming does expose the HTTP response details. The `MessageStream` that `client.messages.stream` returns has a `headers` method, which gives you the HTTP response headers of the streaming request. Those headers provide access to rate limit information, request IDs and other metadata. A separate method, `status`, returns the HTTP status code of the same request. With `anthropic` as your client:

```ruby
stream = anthropic.messages.stream(
  max_tokens: 1024,
  messages: [{role: :user, content: "Say hello there!"}],
  model: :"claude-sonnet-5-6"
)

p(stream.headers)
p(stream.status)
```